**Retries in Resumable Messages: billing and side effects**

A retry of a resuming request in Resumable Messages, a Claude Platform beta, sends the same resumption token again after a failure. The API bills each retry that it serves. Every served retry generates new output, and it can run server tools again. When a stream fails, remove the new output of that stream from your display.